`claude-button` is the class on the `<a>` element that forms either Claude button, sign-in or Linked billing, in Claude Platform OAuth (beta, subject to change). The element also has an `href`, and it contains the Claude logo as an inline `<svg>` followed by the button's words. This HTML is incomplete alone, since it needs the Claude button CSS. The logo's path data is shortened to `...` here:

```html
<a class="claude-button" href="/auth/claude">
  <svg xmlns="http://www.w3.org/2000/svg" viewBox="0 0 24 24" width="20" height="20" aria-hidden="true">
    <path fill="#D97757" d="..."/>
  </svg>
  Sign in with Claude
</a>
```